`claude_agent_sdk/chief_of_staff_agent/output_reports/hiring_decision.md` is a file in Anthropic's anthropics/claude-cookbooks GitHub repository. It is a sample output report from the chief of staff agent example built with the Claude Agent SDK. Titled "Budget Impact Analysis: Hiring 3 Senior Engineers" and dated December 4, 2024, it is written for TechStart Inc, a made-up company, so every figure in it is sample data. The report works through the budget impact of the three hires, compares alternative options, assesses risks and gives a final recommendation.